**Q:** New to async Rust here. I'm building a small terminal tool with the Anthropic Rust SDK (beta), and I want Claude's words to appear live instead of all at once. What does the loop look like, and can I still see how many tokens the answer used?

**A:** Pull events with `try_next()` until the stream runs out, and print whatever `text_delta()` gives you. That method returns an `Option`, so `if let` prints only when an event carries text. Because the stream was opened with `accumulate()`, you can call `final_message()` after the loop to get the finished message, including its usage numbers:

```rust
let mut stream = client.messages().create_stream(params).accumulate().await?;
while let Some(event) = stream.try_next().await? {
    if let Some(text) = event.text_delta() {
        print!("{text}");
    }
}
let message = stream.final_message().await?;
println!("\n{} output tokens", message.usage.output_tokens);
```

The output token count is in `message.usage.output_tokens`.